`BucketName`, for an Enterprise Frontier Safeguards (EFS) bucket that another company registers, is the name the customer already gave that company. Before deploying the CloudFormation template, the customer hands over this name along with the AWS account ID and the AWS region. After deploying, the customer reports that the work is done, and the company presses "Test setup". The customer does not press it. Wherever the template file speaks of the Claude Console or points to Anthropic, the customer turns to that company.